# Incident review: a bad API key that surfaced mid-session in Claude Managed Agents

**What happened.** A developer stored a Notion key as an `environment_variable` credential in a vault, the credential store of Claude Managed Agents (beta). The last characters of the key were lost while pasting. The create request succeeded, and the problem appeared only later, when an agent called Notion during a session and an authentication error was emitted. The session carried on.

**Why creation didn't catch it.** Vault credentials are stored exactly as provided and are not validated until session runtime. An invalid one shows up as an authentication or downstream error during the session. That error is emitted, but it does not block the session from continuing, so neither a successful create nor a session that keeps running proves that a credential works.

**The repair.** The secret value was corrected with an ordinary update. Secret values and `display_name` can be updated on an existing credential, and so can `injection_location`, on environment-variable credentials only.

**A second change that needed more work.** The team also wanted to rename the variable from `NOTION_KEY` to `NOTION_API_KEY`. That name is the credential's `secret_name`, one of four immutable fields along with `mcp_server_url`, `token_endpoint` and `client_id`. The developer archived the credential, which purged its secret, and created a new one under the new name, supplying the key again.

**What the review also found.** The key carried write permissions although the agent only had to read pages. An agent can do whatever its key permits, so the extra rights enlarged the blast radius of any unexpected behavior. The replacement credential holds a key limited to what the task needs.

**Follow-up.** The application now watches each session for authentication and downstream errors after a credential is added or changed.